The `GheConfigurationUpdated` object, type `ghe_configuration_updated`, appears in the Compliance API feed (`GET /v1/compliance/activities`) when an admin updated a GitHub Enterprise (GHE) configuration. It holds previous/new field pairs, meaning an old value next to its replacement, only for the settings that changed in that particular update. Secret credentials never appear in the object. For those, it records nothing more than whether they were replaced.